Usage credits pay for the activity of Home Screen widgets made with Claude for iOS once the plan's usage limit is passed, provided the credits are turned on. These widgets are in beta on the Pro, Max, and Ultra plans. The credits cover new widgets, changes to widgets, answers a widget gets from Claude, and Claude's safety checks of widget actions. They can be spent even while the Claude app is closed, and auto-reload, if enabled, can buy more. Without credits, a widget that asks Claude shows "Usage limit reached."